A newsroom tools developer shows editors a timeline of what they asked a research agent. She has been generating her own message numbers and stamping them with the browser's clock.

The service supplies both an identifier and a time. When a `user.message` is posted to the beta Send Events endpoint for Managed Agents sessions on Amazon Bedrock, an example 200 response returns it inside `data`:

```json
{
  "data": [
    {
      "id": "sevt_011CZkZGPp1iBcp4kaQSihUm",
      "content": [{"text": "Summarize claim 2291.", "type": "text"}],
      "sent_by": {
        "arn": "arn:aws:iam::111122223333:role/ExampleRole",
        "role_id": "AROAEXAMPLEID",
        "type": "role_actor"
      },
      "type": "user.message",
      "processed_at": "2026-03-15T10:00:00Z"
    }
  ]
}
```

The `type` and `content` match what was sent. Three fields are added: an `id`, here beginning with `sevt_`, a `sent_by` object naming the sender, and a `processed_at` timestamp. Her timeline can key each row on `id` and display `processed_at` in place of the local clock.